`BetaClaudeTagReplyMode`, defined in the beta Claude Tag API, describes how Claude takes part in a Slack channel. Only a channel stores a reply mode. Four types are listed for it, and the reference notes that more types can be added:

```
BetaClaudeTagReplyMode = BetaClaudeTagReplyModeAutomatic or BetaClaudeTagReplyModeMentionOnly or BetaClaudeTagReplyModeAlwaysAwake or BetaClaudeTagReplyModeThread
```